A parent organization is the top of a Claude Enterprise tenant, and the workload organizations beneath it are its linked organizations. When the parent turns off the Compliance API, the change doesn't reach every one of them. The Compliance API stays on for linked Claude Console organizations with Enterprise Frontier Safeguards, which also can't turn it off themselves.